**Q: Swapping Claude Opus 5.5 for Claude Fable 5.2 this week. Change the model, leave the effort config alone, ship it?**

Rerun your effort sweep before shipping. A sweep means running your evals at each effort level, the setting that controls how much the model thinks, and picking the one that fits. The levels rank the same way across Claude models, so `high` still sits above `medium`. The amount of thinking behind each level can differ from one model to another, though.

For that reason, a value tuned on Claude Opus 5.5 shouldn't be carried over to Claude Fable 5.2, and the same applies to a value tuned on Claude Fable 5.1. Start the new sweep at `high`, the default for Claude Fable 5.2 on the Claude API.